In a chemistry lab, an assistant built on the Claude API gives a technician one step, then sits idle while the step is carried out. After each wait, the whole conversation is billed as if it were new.

The 1-hour prompt cache duration is meant for loops that wait on people between turns. It has a price: cache writes cost 2x base input, against 1.25x for the default duration (confirm both against current pricing). The extra pays off only through the cache misses it prevents. When a gap exceeds an hour, the longer duration costs more than the default.

Choose the TTL, the cache entry's lifetime, from the distribution of gaps rather than their average. Quick confirmations mixed with overnight waits can average out to a gap that never occurs. Measure from the start of one request to the start of the next, because generation time counts against the TTL.